G0-codes, as the `procedure-coding` skill in Anthropic's anthropics/healthcare repository describes them, are HCPCS Level II codes for Medicare preventive and screening services. The skill's examples are the annual wellness visit, advance-care-planning, depression or alcohol screening, and diabetes prevention. Claude is to code one only when the note documents that the specific service was performed at this visit, not when the topic appears in history.